An inventory agent that checks stock, reads the count and then decides what to order benefits from thinking in the gaps between tool calls. On the Messages API with Claude Opus 4.5 or Claude Haiku 4.5, that behavior has two joint requirements: the request uses extended thinking, which is deprecated, and it carries this beta header:

```text
interleaved-thinking-2025-05-14
```

The capability unlocked by that combination is called interleaved thinking.